**Design note: a Claude assistant attached to a support ticket system**

This note draws on reference answers in the evaluation set of the Claude Cookbook's Retrieval Augmented Generation (RAG) guide, published July 2, 2024. RAG supplies Claude with content retrieved from a knowledge base, such as customer support documents.

**Capabilities relied on.** Interactive systems and personalized experiences rest on two Claude capabilities: question answering and text analysis. The second includes understanding a person's sentiment and preferences.

**Ticket intake.** Claude can be connected to a ticket system in two ways.

| Approach | Advantage | Drawback |
|---|---|---|
| Push-based, with webhooks | More scalable | Needs a public endpoint, which has security implications |
| Pull-based | Easier to implement | Makes unnecessary calls to the ticket system |

The first version of this design uses the pull-based approach because the team wants the simpler build and accepts the wasted calls. A move to webhooks would bring better scaling, and the public endpoint would then need a security review.

**Retrieval.** Support documents and incoming questions are converted to embeddings, which are numeric vectors, using Voyage AI. Voyage normalizes these vectors to length 1. Dot product and cosine similarity are therefore equivalent for comparing two of them, and the design uses dot product.

**Prompting.** The prompt includes sample tickets paired with model replies. Examples lower the chance that Claude misinterprets the instructions, hold replies to a consistent structure and style, and steer Claude toward the output the team wants.